Anthropic's system card for Claude Fable 5, found at https://www.anthropic.com/claude-fable-5-mythos-5-system-card, documents the model's safety evaluations and the deployment decisions made about it. The same card covers Claude Mythos 5 as well. Claude Mythos 5 shares Claude Fable 5's specifications and pricing, but it is offered separately for defensive cybersecurity workflows and only to organizations verified through Anthropic's verification programs, such as the Cyber Verification Program.